The prerequisites for the Claude Platform MCP tunnels quickstart (research preview) are three. First is Docker with Docker Compose, on a machine that has outbound internet access. Second is a role in the Claude Console that can manage MCP tunnels. Third is OpenSSL 1.1.1 or later, which comes preinstalled on macOS and most Linux distributions; Windows users install it separately and make sure the `openssl` binary is on `PATH`.